**Q: Claude started messaging our users in the middle of Cowork tasks. We capture content with `otlpContentCapture`, so I'm curious what our collector receives for those messages.**

It depends on what the setting lists. Claude Desktop v18.19841.1 (2026-12-01) changed Cowork tasks in third-party (3P) deployments where `otlpContentCapture` lists `assistantResponses`, `userPrompts` or `toolDetails`: Claude became able to send the user messages during a task.

A collector that captures Claude's responses gets each of those messages as a response. If `toolDetails` is the only value listed, it records only the message's length and not its text.